# Decision guide: which Anthropic help route fits your situation

Anthropic's support messenger hosts Fin, an AI support bot, and is the usual starting point for Claude users. Choose the route that matches your case.

**You use Claude for free and can log in.** Click your initials or name in the lower left corner of Claude.ai, select "Get help," and search the help resources or chat with Fin. Free users have all help documentation and Fin, and can get account deletion support when self-serve deletion is unavailable.

**You cannot get into your Claude account.** Open the Help Center, click the message icon in the lower right corner, start a conversation and select "I can't login." This route covers three needs: account deletion, data exports and subscription support.

**You pay for Claude and are locked out.** Use the same "I can't login" route. The support team can help locate your login information, process a subscription cancellation and check whether you are eligible for a refund. Before doing any of these, the team needs to validate details about your account and the payment method you used.

**You need a regional channel.**

- In the EU, Anthropic has a designated single point of contact for users under the DSA.
- In the UK, the "Report a concern" route accepts reports of non-compliance with UK OSA duties. It covers illegal content safety duties, content reporting obligations, freedom of expression and privacy, and Anthropic's use of proactive technology in breach of its Terms of Service.
- In Australia, a separate route handles reports of non-compliance with the DIS Standard and explains the role and functions of the eSafety Commissioner.